**Splitting Claude Code cache writes by lifetime**

Prompt cache writes can carry a five-minute or a one-hour lifetime, and Claude Code v2.1.300 or later reports how many tokens went to each. A pair of zeros doesn't prove that nothing was cached: if the API response omits the breakdown, each count is `0` while `cache_creation_tokens` can still be positive. Look for the five-minute figure in `cache_creation_5m_tokens` and the one-hour figure in `cache_creation_1h_tokens`, on the `claude_code.api_request` OpenTelemetry event.